**Triage sheet for automated dependency upgrades in Bedrock services**

An upgrade bot opens pull requests against repositories that call Claude Opus 4.6 through Amazon Bedrock's `bedrock-runtime` endpoint. The reviewer's concern is API version `2026-10-21`: the latest Anthropic SDK sends it by default, Claude models numbered 4.6 or lower don't support it on Bedrock, and requests can fail with a 400 error. These services should keep and pin their current SDK version. The table gives the install forms that select the last major version before that API version.

| Language | Install form to preserve |
|---|---|
| Python | `pip install -U "anthropic[bedrock]<2"` |
| TypeScript | `npm install @anthropic-ai/bedrock-sdk@0` |
| PHP | `composer require "anthropic-ai/sdk:<1.0" aws/aws-sdk-php` |
| Ruby | `gem "anthropic", "~> 1.0"` beside `gem "aws-sdk-bedrockruntime"` |
| Java, Gradle | `com.anthropic:anthropic-java:2.+` and `com.anthropic:anthropic-java-bedrock:2.+` |
| Java, Maven | both artifacts at `[2.0.0,3.0.0)` |
| C# | `dotnet add package Anthropic.Bedrock --version 0.14.1` |

**Pull request 1 raises `anthropic-java` to major version 3.** Decline it. Both Java artifacts stay at major version 2.

**Pull request 2 moves the C# `Anthropic` package to version 13.** Decline it too. A project on `Anthropic.Bedrock` 0.14.1 must keep `Anthropic` below 13. While in that repository, confirm that the deployment sets `AWS_REGION`, because 0.14.1 can't read a region from the AWS configuration file.

**Pull request 3 touches a Python job that calls `InvokeModel` through Boto3 only.** The API version concern doesn't arise. Code that uses an AWS SDK writes `anthropic_version` into the request body itself, so the Anthropic SDK's new default never reaches those requests.